# Style guide for a digest of Claude Tag setting changes

Our daily digest turns `ccr_agent_updated` events into sentences for admins. The Activity Feed records this event when a Claude Tag setting changes on a Slack channel or workspace, provided that the Compliance API is on. The Claude Tag API is in beta and limited to Claude Enterprise organizations. The event's `updated_fields` list uses feed names, which the digest translates back into setting names.

**Wording for each name**

- For `slackbot_version`, write "`enabled` changed". Don't describe it as a version change.
- For `system_prompt_addendum`, write "`instructions` changed".
- For `default_model` and `default_environment_id`, drop the `default_` prefix and write `model` and `environment_id`.
- For `guest_policy`, print the name unchanged.
- For `self_sleep` and `wake_level`, write one line, "`reply_mode` changed". Every change to that setting lists both names.

**Handling `is_virtual`**

Never print `is_virtual` as a setting, because it names none. Add a note instead: "Before this API request, nobody had stored a setting or attached a Bundle here." The name appears for a channel that had no settings when it was set up, for example by Claude's first use, a person adding Claude, or the API. It also appears for a workspace in which Claude was never used, unless connecting its Enterprise Grid set the workspace up.

Avoid the phrase "untouched channel" in that note. Two things can exist without counting as stored settings for `is_virtual`. The first is a reply mode that a person chose in Slack, even when a read returns it. The second is the starting model of a code channel, which is a channel started from another channel.